**Letting HR handle joiners and leavers**

Every Monday, Chloe in HR at a retail chain sends IT a spreadsheet of new hires and departures so that someone can update the Claude Enterprise roster. She could do it faster herself.

The User Management admin permission on a custom role fits. With "Can manage," Chloe can invite members, change member roles, remove members, and manage pending invitations. This permission doesn't let her grant or revoke the built-in Owner, Admin, or Primary Owner roles.

Her assistant, who only checks whether someone has been added, needs "Can view." That level opens the Members page as read-only, with no adding, editing, or removing.

An Owner sets each level on the Permissions tab of a role in Organization settings > Roles and assigns the role to the right group. The permission applies only to members whose role is set to "Custom."